A plan change invoice is issued immediately when a subscriber to a web-purchased Claude Pro, Max, or Ultra plan upgrades partway through a billing cycle. The upgrade resets the billing cycle. The invoice charges one full billing cycle of the new plan, less a prorated amount for the value remaining in the old plan. Upgrading from Pro to Max, for example, costs one full month of Max minus the unused value of the current Pro cycle. The next renewal invoice charges the full price.